**I run a small SaaS product, and popup tools always seem aimed at online shops. Would the Popups Design & Copy - Automations.app plugin suit me, and what kinds of popup does it make?**

SaaS is one of the audiences named in the plugin's Claude marketplace listing. The listing says Popups Design & Copy - Automations.app is for creators, agencies, ecommerce, SaaS and any industry, so by its own description it is not limited to shops. It names five popup types that the plugin designs: lead capture, newsletter, discount, exit-intent and spin-the-wheel. For a SaaS site you could, for example, ask for a lead capture or newsletter popup, while a store might ask for a discount or spin-the-wheel one.